**My unattended Claude Code job hit a usage limit and sat there waiting. I use `CLAUDE_CODE_RETRY_WATCHDOG`. Can I make it give up when the reset is a long way off?**

Yes. Claude Code 2.1.301 (October 15, 2026) added the `CLAUDE_CODE_RETRY_WATCHDOG_MAX_USAGE_LIMIT_WAIT_MS` environment variable for this situation. It works with unattended retry mode, the mode controlled by `CLAUDE_CODE_RETRY_WATCHDOG`.

With the new variable set, unattended retry mode ends a request at a usage limit that resets too far away, instead of waiting for the reset. Make sure the machine running the job has 2.1.301 or later, which `claude --version` will show.